Neither customers who qualify for zero data retention (ZDR) nor those who don't should have their Claude requests land in a workspace that any API-enabled user can reach. On the Claude API, that describes the Default Workspace, which anyone whose organization role permits API access can use. Create a workspace for each group instead. Since settings aren't copied from other workspaces, review each new one's rate limits and spend limits first, plus data residency settings if you rely on US-only inference.